**Q: Roughly how much quality do I give up by using one generic `to_json` tool instead of a purpose-built schema with Claude on Amazon Bedrock?**

The Claude Academy course "Claude with Amazon Bedrock" puts it at about 90% of the quality of a dedicated schema for 10% of the setup work. The saving comes from the design: a single `to_json` tool accepts any object structure, and the prompt describes the fields you want.

According to the course, that trade suits most use cases that need structured data extraction without the overhead of managing schemas. The remaining gap matters for critical production extraction, complex nested data structures, and tasks that need the highest possible accuracy, where a dedicated schema is the better choice.